Task 2 Verification, within the Task 5 (Report Assembly) checklist of Anthropic's initiating-coverage skill, examines the financial model before the report is written. The model must exist and be openable. It must have 5 years of projections and Bull/Base/Bear scenarios, along with a complete revenue-by-product table of 20-30 rows and a complete revenue-by-geography table of 15-20 rows.